Where a request is going and where in that request the secret lands are two scopes that a developer sets separately. Consider an environment variable credential in a Claude Managed Agents vault (beta) that is limited to `api.notion.com` with headers enabled and the body disabled. A header sent to that host gets the real value. A body sent to the same host does not, and neither does a header bound for an unlisted host. The destination scope is `networking.allowed_hosts`, and the request-part scope is `injection_location`.